Linked billing has its own instructions for testing and publishing, and a Sign in with Claude OAuth app (beta) that offers it follows those instructions. That switch doesn't remove the sign-in rules, which continue to apply to the app. Only a confidential client, the client type for apps with a back end that you run, can add Linked billing.